An independent security consultant, Marit, wants every agent in her audit script to carry the same ground rules for a client engagement. She also wants the agent to know where it is on disk without her spelling that out by hand.

In the Claude Agent SDK for Python, the preset form of `system_prompt` covers both needs:

```python
options = ClaudeAgentOptions(
    model="claude-opus-4-7",
    cwd=str(TARGET_DIR),
    system_prompt={"type": "preset", "preset": "claude_code", "append": ENGAGEMENT_CONTEXT},
)
```

This keeps Claude Code's default system prompt and adds her text through `append`. Since the default prompt already tells the agent its working directory, the agent never has to guess its location.

The Claude Cookbook's vulnerability detection agent appends an `ENGAGEMENT_CONTEXT` block this way. It records that the code owner authorized the work, that the sandbox is isolated and read-only, and that findings go to responsible disclosure. Marit must keep those claims true for a real target.